# Worked example: two developers, one SSH login

Priya and Marco both connect to a Linux host as the same SSH user. Marco ran Claude Code there in a terminal, entirely on Amazon Bedrock, and his session includes a scheduled prompt. Priya uses Claude Desktop 6.28899.6 or later on Amazon Bedrock, where `/resume` continues sessions saved on the host.

**She opens the list.** Priya starts a new session in the same folder and types `/resume`. Because the login is shared, Marco's session is there for her to see. His file passes the Amazon Bedrock check, so Claude Desktop fetches 64 KiB from its start and 64 KiB from its end. For session files in the folder that don't pass, her device gets just the name, the project folder's name, the size, and the time.

**She selects by title.** The title looks like her own work, and nothing more is needed to select a conversation she has never seen. Claude Desktop doesn't vouch for its contents. Though she has sent nothing yet, Marco's whole conversation is copied into Claude Code's store on her device, together with its subagent files and all `agent-*.jsonl` files in the project folder, which go unchecked.

**She sends a message.** The Claude Code engine on the host sends the earlier conversation, with its tool results, to Amazon Bedrock. It regards Marco's turns as its own history and, like `claude --resume`, acts on what the file records without asking Priya. His scheduled prompt is set up again and runs when it is due. Claude Desktop writes her turns into Marco's file.

**The fix.** The administrator gives Priya and Marco separate SSH users.